**A third-party Mac opens the claude.ai sign-in page**

When Claude Desktop in a third-party deployment opens the claude.ai sign-in page on a Mac, the connection may exist only in a user-level profile. Such a connection no longer works once the Mac carries a machine profile, meaning a computer-level one. The connection belongs in the machine profile, and it should be moved there first. The related change came in v6.6395.0 on 2026-11-17, which turned Setup's `.mobileconfig` export into a machine profile.